An error-free run of the report builder does not prove that a `v1` or `v2` directory is complete in a `/claude-api build-eval` eval of a Claude-powered app. When the explanation (`change.md`), the unified diff (`change.patch`) and the before/after snapshot pairs are missing from such a non-baseline variant, nothing fails and the report is generated anyway. The omission shows up as an empty Harness Changes panel.